**The session has a project, but the usage doesn't**

It can look odd when a session belongs to a project and part of its usage isn't listed under that project in the Usage and Cost Analytics API. Some usage that occurred with no project assigned is reported that way. A date range reaching back before your organization had reporting by project behaves similarly for most of that earlier usage. In a beta report (header `analytics-usage-cost-2026-08-24`) grouped by project and project tag, both appear in the rows without a project ID.